**Why would `left_click` in Claude's computer toolset have a `text` field? And can the coordinate be missing?**

For `left_click`, `input.text` is a modifier to hold, such as `"shift"`. The coordinate is `[x, y]`, or `None`, which means click at the cursor. The method returns nothing, and Claude reads "Clicked." The `type` and `key` tools also receive `input.text`, and `key` has an optional `input.repeat`.

These methods belong in a `BetaAbstractComputerToolset20260801` subclass (beta, Claude Python SDK), where `self.display` is your desktop wrapper:

```python
def left_click(
    self, context: BetaToolsetCallContext, input: BetaComputerLeftClickInput
) -> None:
    self.display.click(input.coordinate, input.text)

def type(
    self, context: BetaToolsetCallContext, input: BetaComputerTypeInput
) -> None:
    self.display.type(input.text)

def key(self, context: BetaToolsetCallContext, input: BetaComputerKeyInput) -> None:
    self.display.press(input.text, input.repeat or 1)
```